**Reusing an uploaded image in a request to Claude**

Once an image is stored with the Files API, a Claude API request can name the image by its file ID instead of carrying the image data. The block's outer `type` stays `"image"`, while the `type` within `source` becomes `"file"` and the ID goes in `file_id`. The Python below uploads with an API client called `client` and then refers to the stored image:

```python
with open("vision-example.jpg", "rb") as f:
    uploaded = client.files.upload(
        file=("vision-example.jpg", f, "image/jpeg"),
    )

content = [
    {
        "type": "image",
        "source": {"type": "file", "file_id": uploaded.id},
    },
    {"type": "text", "text": "How many birds are in this picture?"},
]
```